**Q: Beyond allow and deny, can a Claude Code hook change a tool's arguments or its output?**

Three events can rewrite content. `PreToolUse` replaces a tool's arguments before it runs, using `updatedInput` directly under `hookSpecificOutput`. `PermissionRequest` also uses `updatedInput`, but one level deeper, inside the `decision` object:

```json
{
  "hookSpecificOutput": {
    "hookEventName": "PermissionRequest",
    "decision": {
      "behavior": "allow",
      "updatedInput": {
        "command": "npm run lint"
      }
    }
  }
}
```

`PostToolUse` works on the other side of the call: `updatedToolOutput` replaces the tool's result, with limits in a Cowork cloud session. Watch the nesting of `updatedInput` when you move logic between the first two events.